**Password prompt in the Claude Code launcher script: OK or not?**

Not OK. A launcher configured with `CLAUDE_CODE_PROCESS_WRAPPER` (Claude Code v2.1.208 or later, ignored on Windows) must not read standard input. A command that reads it before the final `exec`, such as one that asks for a password, can fail in two ways. It can wait for input that never comes, leaving the session stuck. It can also consume input meant for Claude Code, and the session can then run without that input and report no error.

Redirect the input of any such command from `/dev/null`. Here `/opt/corp/setup-step` stands for your own command:

```bash
#!/bin/sh
/opt/corp/setup-step < /dev/null
exec "$@"
```